Why would a conversation still appear in a list while the photo attached to it cannot be downloaded? A developer building a catalogue tool for an auction house hits exactly this and suspects a bug in her download code.

The behaviour is normal for the Claude Compliance API. Deleting a chat in claude.ai usually deletes the files attached to it as well, with some exceptions, yet the chat itself remains listed. Seeing the chat therefore says nothing about whether its attachments survive.

A file 404, with type `not_found_error`, has two general meanings: the file ID does not exist in any organization the key can read, or the file has been deleted. She should check whether the chat's `deleted_at` is populated, or look for its `claude_chat_deleted` activity in the Activity Feed. IDs starting `claude_proj_file_` differ, because they change on each save and an old one usually fails while the file remains.